The tunnel stack of a Claude Enterprise MCP tunnel does not renew the tunnel's certificate authority (CA). Once that CA expires, requests through the tunnel fail, so replacing it is the operator's job. The deadline depends on the deployment. In general, the replacement has to be finished before the CA's expiry date. If you supplied a CA together with its key, you must complete it more than 90 days ahead of that date.